The marketing lead at a children's clothing label tried a demo of the new shopping assistant and sent one note back: it should introduce itself as "Pip", mention the label by name, and sound warm and playful. The developer built the demo by hand from Claude for commerce, the open-source blueprint for shopping and merchant agents on Claude.

Those three requests line up with the three identity settings in a manual adaptation of the reference: the developer sets the brand name, the assistant name, and the voice. Here that means the label's name, "Pip", and the playful tone.

This is one of three tasks in adapting the reference by hand. The others are implementing the shopping or merchant backend interface over your services and switching off the systems you don't have with the configuration flags, so that their tools and prompt lines drop out.